A legal research query about a regime, an enforcement precedent or regulator guidance can come back with few results or none. During a launch review run with Anthropic's product-legal plugin, Claude is instructed not to patch such a gap with web search or model knowledge unless it has asked. It reports what the configured tool, whether Westlaw, CourtListener, regulator sites or a firm platform, returned, and it stops there. The launch-review skill in the claude-for-legal repository on GitHub calls this rule "No silent supplement."